**Twenty occurrences on a weekly schedule in Zoom**

A weekly series that stops after 20 occurrences is the sample schedule in the Zoom plugin's meeting lifecycle example, part of the plugin's rest-api skill in Anthropic's knowledge-work-plugins repository. The count goes in `end_times`. The days are passed as one string of numbers separated by commas, `weekly_days: '1,3,5'`. The weekly pattern itself comes from `type: 2` together with `repeat_interval: 1`. All four fields sit inside a `type: 8` meeting (recurring with a fixed time), in the nested object named `recurrence`.

```javascript
const recurringMeeting = {
  topic: 'Weekly Team Sync',
  type: 8,
  start_time: '2025-03-15T10:00:00Z',
  duration: 30,
  recurrence: {
    type: 2,
    repeat_interval: 1,
    weekly_days: '1,3,5',
    end_times: 20
  }
};
```